**Diligence as a property of organizations**

Anthropic's AI Fluency effort aims to help professionals develop practical, responsible approaches to collaborating with AI. A key component of AI Fluency is writing AI diligence statements and taking full responsibility for what AI produces. Such a statement works like a methods section for AI collaboration: it explains what the AI did, what the person did, and how the result was verified.

An individual writes the statement, but the surroundings decide whether the practice survives. Diligence statements work only when people feel safe writing them. Disclosure can feel risky for several reasons: policies may be unclear, colleagues may pass judgment, or an author may fear that mentioning AI will make the work seem less valuable. Under those conditions people take one of two paths. Some stop using AI, and others keep using it but stop being honest about it. Each outcome is worse than transparent use.

Leaders set the tone. A manager who attaches a diligence statement to their own deliverables signals that disclosure is a professional norm and not an admission of weakness. A team lead who explains how a tool such as Claude helped draft a strategy document, and what they changed while reviewing it, hands colleagues a concrete model to follow. Transparency spreads, but it needs a visible starting point.

Policy is a second lever. Organizations should avoid rules that treat AI use as inherently suspect. The reasoning runs in a chain: the goal is responsible use, responsibility depends on honesty, and so a culture that penalizes honesty will not obtain responsibility either.